**I'm deep into a Claude Code conversation and realized I should be in a different repo. Do I have to quit and lose all this context?**

No, run `/cd <path>`. That command changes the session's primary working directory, which differs from `/add-dir`, where a second directory is added beside the current one. Your conversation comes along. Claude Code loads the `CLAUDE.md` from the new directory, and if you've never worked there before, it asks you to trust the workspace.

```
/cd ../other-repo
```

When you want to return to this conversation later, run `--resume` from the new directory, and Claude Code will find the moved session there.